A protocol writer at a small device company receives a spreadsheet from a consultant that shows only a final patient count. She wonders which inputs she has to ask for before she can describe how that count was reached. Section 9.2 of `FDA-Clinical-Protocol-Template.md`, the Phase 2 and 3 trial template in the clinical-trial-protocol skill of Anthropic's anthropics/healthcare repository, gives her a list.

A sample size determination must specify, among other items, the outcome measure used for the calculations, which the template notes is "almost always the primary variable." It must also name the test statistic, state the null and alternative hypotheses, give the Type I error rate (alpha), and give the power level, for which the template offers 80% power as an example. These details are part of the information needed to validate the calculations, so she requests each one from the consultant.